A help-desk bot that runs on Azure-hosted Foundry for one customer and on Google Cloud for another can keep the same Haiku model and still summarize chats on its own schedule. Claude Haiku 5.5 is listed for on-demand compaction, a Messages API beta, on Microsoft Foundry whether hosted on Azure or on Anthropic, and on Claude Models on Google Cloud whether Anthropic managed or Google managed. The feature requires the `compact-2026-09-04` beta header.